`MeetingServiceEventListener` is a C++ template in the Windows Meeting SDK reference of the partner-built Zoom plugin, kept in Anthropic's knowledge-work-plugins repository. Its constructor receives three function pointers named `onJoined`, `onEnded` and `onInMeeting`, and stores them as `onMeetingJoined`, `onMeetingEnded` and `onInMeetingCallback`. The stored callbacks are dispatched from `onMeetingStatusChanged(MeetingStatus status, int iResult)` as the meeting status changes.

```cpp
MeetingServiceEventListener::MeetingServiceEventListener(
    void (*onJoined)(),
    void (*onEnded)(), 
    void (*onInMeeting)()
) : onMeetingJoined(onJoined), 
    onMeetingEnded(onEnded),
    onInMeetingCallback(onInMeeting) {}
```